**Q: We moved our commerce-agents build to a 5.5 model, and text written next to a card call stopped showing up. Where is the reply text supposed to go?**

According to the commerce-ui-tools skill in anthropics/commerce-agents, the 5.5 models return text written beside a tool call as a thinking block, which no host shows. The reply's text is therefore the turn's last round, which calls no tool.

An earlier model works differently. Its text goes ahead of the components, and a round of clean components with `present_suggestions` (the chips tool) beside them ends the turn. See `close_on_presentation` and `round_closes_turn` in `commerce_common/turn.py`. The Agent SDK runtimes close the turn through a `PostToolBatch` hook, `close_on_presentation_hook` in `commerce_common/agent_sdk.py`.